EFS setup, meaning the configuration of the Enterprise Frontier Safeguards beta on Claude Platform, happens in the Claude Console and has five parts:

1. Get access.
2. Add cloud resources, which are the storage buckets and encryption keys.
3. Turn on EFS for a workspace.
4. Set a policy for new workspaces, which is optional.
5. Check the setup.

Planning should come before the first part, since some of the choices cannot be reversed afterward.